Start with the platform when deciding how to give Claude a PDF, because not every platform accepts every method. After that, look at the file itself. If it is big or will be consulted many times, upload it with the Files API and cite its `file_id`. If it is already online, cite its URL. If it exists only locally or lacks a URL, encode it as base64. Whichever method is chosen becomes the source of a `document` content block in the Messages API request.